A freelance developer named Tomás has three kinds of instructions for Claude Code. Some are habits that he wants everywhere, some describe one client's project, and some apply only to a single folder of that project. He wonders whether all of them must be crammed into one place.

They need not be. Claude Code looks for `CLAUDE.md`, the markdown instruction file that it reads automatically, in several locations and merges what it finds, from broad to specific:

```
~/.claude/CLAUDE.md      every project on the machine
<repo-root>/CLAUDE.md    this project
<subdir>/CLAUDE.md       that subdirectory
```

Tomás puts his habits in the first file, the client's architecture, conventions and commands in the second, and the folder's rules in the third. The subdirectory file behaves differently from the others: Claude Code loads it on demand, when Claude reads files in that directory, and not at session start.